A legal operations manager is evaluating the Employment Counsel plugin (employment-legal) from Anthropic's anthropics/claude-for-legal repository. Before her team feeds new evidence into a live inquiry, she wants to know what Claude is told to read first and in what order.

The `investigation-add` skill sets two opening steps. First, it tells Claude to load the plugin configuration from this path:

```
~/.claude/plugins/config/claude-for-legal/employment-legal/CLAUDE.md
```

According to the plugin's README, that file is where the user's configuration is stored, and it survives plugin updates. Second, the skill tells Claude to load the `internal-investigation` reference skill and run its Mode 2, which is named Add data. The order is fixed in the numbered instructions: configuration first, then the reference skill. The detailed process for handling the new material is kept in `internal-investigation`, which explains why `investigation-add` hands the work to that mode.